**Q: New here. What are the steps to get the Claude for Healthcare fraud-detection skill running?**

Work from the `skills/fraud-detection` directory:

```bash
cd skills/fraud-detection
export CLAUDE_HEALTHCARE_DATA="${CLAUDE_HEALTHCARE_DATA:-$HOME/.claude/data/healthcare}"
node scripts/fetch-reference.js 2026q3
claude
```

The `fetch-reference.js` command is a one-time step that downloads about 2GB of reference data into `data-cache/`. Before launching `claude`, follow LOAD-CLAIMS.md to populate `corpus.duckdb` in that same `data-cache/` directory from your claims extract. Once `claude` is open, run `/fraud-detection`. The per-finding fan-out can be watched live with `/workflows`.

The plugin is experimental and provided as-is for evaluation against test or sandbox systems.